Dae-jung, a QA engineer, notices that something begins listening on a local port whenever he runs the test suite of the Anthropic TypeScript SDK. He would like to keep that stand-in server running between test runs.

The `CLAUDE.md` file in anthropics/anthropic-sdk-typescript explains it. Where `./scripts/mock` exists, `./scripts/test` starts a mock API server on port 4010. It skips that step when a server is already up or when `TEST_API_BASE_URL` is set. The mock server needs Node.

To run the server by itself, Dae-jung calls the mock script. It serves `scripts/mock-spec.json.gz` unless he passes a spec path or URL, and `--daemon` runs it in the background:

```sh
./scripts/mock --daemon
./scripts/test
```

Because a server is already up when the second command runs, `./scripts/test` doesn't start another one.